"Share & copy link" on Claude Team and Enterprise plans shares more than the artifact itself. It applies to legacy artifacts, which are artifacts made in a chat, and the people who view one also get access to the attachments and files in that chat. Review the chat for sensitive documents before you click the button, because those documents become available to viewers along with the artifact.